Fast mode, the synchronous way to transcribe a file with Zoom Scribe, has a request-shape mismatch that the partner-built Zoom plugin's Scribe troubleshooting guide (anthropics/knowledge-work-plugins) points out. The docs show a JSON request with a `file` URL, while the official quickstart also proxies multipart upload and forwards a `FormData` request. The guide lists two symptoms: the browser request stays pending for a long time, and the backend eventually returns a timeout or an empty upstream reply.